Having just saved Amplitude keys in a Claude Tag bundle, Kenji, a platform engineer at a recipe app, assumes Claude is now limited to looking things up. It isn't yet.

The Amplitude API key credential is created with the `/api/` path prefix. That prefix covers Amplitude's REST APIs and keeps the key pair off the rest of `amplitude.com`. It doesn't limit HTTP methods, and an Amplitude key pair can also call write and user-deletion endpoints. Kenji has to add the method restriction himself:

1. Under **What's in it**, open the menu on the Amplitude row and click **Edit**.
2. In the **Edit connection** dialog, clear **All methods** under **Methods**.
3. Select `GET`.
4. Click **Save**.

A new bundle applies nowhere until places are added, so he finishes this before choosing any workspace or channel.